**Need the smallest Python snippet that creates a Managed Agents cloud sandbox able to reach package registries. What else can it reach?**

With the Python SDK and the Claude Managed Agents beta:

```python
environment = client.beta.environments.create(
    name="python-dev",
    config={
        "type": "cloud",
        "networking": {"type": "limited", "allow_package_managers": True},
    },
)

print(f"Environment ID: {environment.id}")
```

The environment is the sandbox configuration, and `environment.id` is the value that you will pass when starting sessions. Choose a `name` that is unique and descriptive, so this environment is easy to distinguish from your others. Networking here is `limited` with package managers permitted, which opens a set of public package registries and code hosts. Any further host, such as an API that your agent calls, has to be listed in `allowed_hosts` inside `networking`.